Pasting a setup token at a terminal prompt is how a Helm install of a Claude Enterprise MCP tunnel receives it during replacement of a certificate authority that setup created. Clear out any earlier Secret with `kubectl -n mcp-tunnel delete secret tunnel-setup --ignore-not-found`. Capture the token that an Owner created using `read -rs TOKEN`, then pipe it into `kubectl -n mcp-tunnel create secret generic tunnel-setup --from-file=setup-token=/dev/stdin`. Swap in your own install name where it differs from `mcp-tunnel`. The output `secret/tunnel-setup created` confirms that the `tunnel-setup` Secret now exists.